**What `medium` effort buys on Claude Sonnet 5**

`medium`, one step below the default `high` in the Claude API effort parameter, suits cost-sensitive use cases that need fewer tokens and can trade away some intelligence. As a rough comparison, Claude Sonnet 5 at `medium` matches the intelligence of Claude Sonnet 4.6 at `high`. Hard workloads may show under-thinking at this level. In that case the first lever is a higher effort level, and prompting directly for more thinking is for situations needing finer control.